Dmitri, a restaurant line cook, is considering a finance add-on for Claude. He asks whether it can keep track of what he tells it about his plans, drop something that is no longer true, and let him correct a wrong guess.

Era Context, a personal finance plugin in the Claude marketplace, lists eight tools under the prefix knowledge, its largest group:

```
knowledge__remember
knowledge__forget
knowledge__recall_history
knowledge__get_financial_context_and_overview
knowledge__confirm_or_reject_inference
knowledge__get_pending_questions
knowledge__defer_question
knowledge__show_question_ui
```

By their names, `knowledge__remember` and `knowledge__forget` speak to his first two points, and `knowledge__confirm_or_reject_inference` speaks to the third. Two others name recalling history and getting a financial context and overview. The last three all name questions: getting the pending ones, deferring one and showing a question UI. Era Context's listing says a user can "tell Claude a goal and get your full financial life in context."